Having just set an assistant's instructions with `anthropic.String(...)`, a new hire on a language-exchange forum assumes every piece of text in the request needs that wrapper, and is unsure where the ampersands go. A teammate shows her the shape of an outgoing message.

In the Anthropic Go SDK, events for a Claude Managed Agents session are unions: structs where one `Of...` field selects the variant. Those variant fields take pointers, so the values of `OfUserMessage` and `OfText` both start with `&`. The `Text` field inside the block is a bare string literal, with no `anthropic.String` around it.

```go
event := anthropic.BetaManagedAgentsEventParamsUnion{
    OfUserMessage: &anthropic.BetaManagedAgentsUserMessageEventParams{
        Content: []anthropic.BetaManagedAgentsUserMessageEventParamsContentUnion{{
            OfText: &anthropic.BetaManagedAgentsTextBlockParam{Text: "Review the auth module"},
        }},
    },
}
```

This `event` goes into the `Events` slice of `anthropic.BetaSessionEventSendParams`, which `client.Beta.Sessions.Events.Send` accepts as its last argument.